**Q: What's the minimum Anthropic Java SDK version for session budgets? We're also eyeing the advisor tool and memory in self-hosted sandboxes.**

Session budgets and the advisor tool both arrived in version 2.53.0 (2026-08-07). That release also added support for pinned inference location and for skills auto-loading from GitHub.

Self-hosted sandbox memory came later, in version 2.57.0 (2026-08-19), which also added web search config for Managed Agents.

For budgets and the advisor tool alone, 2.53.0 is the earliest Java SDK release with support. Since your list includes self-hosted sandbox memory, depend on 2.57.0 or later.